**Q: Model-generated SVG diagrams on a hand-written Claude hillclimb page: inline `<svg>`, sandboxed iframe, or something else?**

Something else: an `<img>` element, which is the only permitted way to show model-written SVG on a hand-written eval or hillclimb page. Pasting it in as inline `<svg>` would treat model output as markup, while these pages handle everything read from disk as data. The sandboxed `<iframe>` is the route for model-written HTML, not SVG.

The page's `Content-Security-Policy` sets `img-src data:`, so supply the drawing as a `data:` URI:

```html
<img src="data:image/svg+xml;base64,...">
```